**Draining** and **Deleting** are Claude Console statuses for customer-owned storage, a customer's own Amazon S3 or Google Cloud Storage bucket used with Enterprise Frontier Safeguards (beta). **Draining** marks a bucket that no workspace uses now, although one did earlier. Keep such a bucket, and keep Anthropic's access to it. **Deleting** indicates that Anthropic is finishing a delete of the storage destination, and you can't use that destination.